**Q: I'm new to TRES Finance. Our transactions are full of outside addresses that nobody has named. How does the onboarding flow help me sort them out?**

Step 6 of the `tres-onboarding` skill, called Export Unidentified Addresses, is built for this. The skill belongs to the TRES Finance plugin for Claude Code, and at this step it invokes `tres-export-3rd-party-contacts`. That skill extracts all unidentified external addresses from your entity's transactions and exports them as an XLSX workbook. The naming is your job: you need to review the workbook and label each address with who it belongs to. Once the labels are filled in, Step 7 imports them back into TRES as contacts.